"Meeting Notes - Governance WG" is the GitHub Discussions category for the notes of the Model Context Protocol (MCP) Governance Working Group. One of the group's six-month success criteria (by 2027 Q2, assuming charter approval in November 2026) is that the category is live and holds notes from every monthly working session held. Another is that the Lead has attended the monthly meeting of Core Maintainers plus Working Group and Interest Group (WG/IG) leads at least 4 times.